Renée, a technical writer, finds that every backend route at her company is documented in a different shape. She wants Claude Code to follow one fixed layout each time.

The example custom skill api-doc, from the skills reference of the claude-automation-recommender skill in the claude-code-setup plugin, shows how to bundle a template. The folder `.claude/skills/api-doc/` holds `openapi-template.yaml`, a YAML skeleton for an endpoint, next to this `SKILL.md`:

```yaml
---
name: api-doc
description: Generate OpenAPI documentation for an endpoint. Use when documenting API routes.
---

Generate OpenAPI documentation for the endpoint at $ARGUMENTS.

Use the template in [openapi-template.yaml](openapi-template.yaml) as the structure.

1. Read the endpoint code
2. Extract path, method, parameters, request/response schemas
3. Fill in the template with actual values
4. Output the completed YAML
```

The endpoint arrives through `$ARGUMENTS`, and the link points Claude to the bundled template. Applying the same template to each route is meant to generate consistent API docs.